**Headers on the Claude API's Delete File call**

*Q: I'm wrapping file deletion in our own HTTP client. Leaving authentication aside, which headers does the Claude API's delete endpoint define, and are they mandatory?*

A: Delete File (`DELETE /v1/files/{file_id}`) defines two headers: `anthropic-version` and `anthropic-workspace-id`. Both take string values, and both are marked optional. In practice, the curl examples for the direct API, Claude Platform on AWS, Google Cloud (Anthropic managed) and Microsoft Foundry all send `anthropic-version: 2026-10-21`. The workspace header appears in the Claude Platform on AWS example:

```bash
-H 'anthropic-version: 2026-10-21'
-H "anthropic-workspace-id: $ANTHROPIC_AWS_WORKSPACE_ID"
```

Your client can model the two as optional string fields, kept apart from the credentials, whose form differs by platform.